**Q: Are Compliance API session transcripts still in beta? We don't want to build an audit process on something unstable.**

For Cowork and Claude Code sessions, they are out of beta. Anthropic's changelog on claude.com, in an entry titled "Compliance API session transcripts are now out of beta," announced that the Compliance API session endpoints became generally available for those two kinds of session. Anthropic's stated reason this matters is that audit and governance teams can build on the endpoints as a stable part of their process. The entry is listed for the Enterprise account type and for Security and Legal departments. General availability covers Cowork and Claude Code specifically. Transcripts of Claude Science and Claude for Microsoft 365 sessions were announced in the same entry as beta.